A journalist covering the consulting industry needs the date, name and partner status for a paragraph about AWS firms that have opened Claude-focused divisions. For Caylent, Anthropic's case study supplies them. In April 2026, Caylent launched ACE, which stands for its Anthropic Consulting and Engineering practice. The launch advanced Caylent's role as a Preferred Services Partner in the Claude Partner Network. The case study calls ACE Caylent's newest practice and says it has been Claude-powered from day one. Randall Hunt, Caylent's Chief Technology Officer, described ACE as "our Anthropic consulting division," through which, together with Caylent Accelerate, the company applies to customers the patterns it uses internally. Caylent also holds a separate status as an AWS Premier Tier Services Partner.